The platform team at Tomasz's employer told him that a key alone isn't enough: every request must also carry a label that sends it down the production route. He uses Claude Code on a Mac at the office and on a Windows laptop when he travels, both through the company's LLM gateway (a proxy between Claude Code and the model provider).

Some gateways route or tag requests with a custom header in addition to the credential, such as a tenant identifier or a routing key. Claude Code sends such headers from the `ANTHROPIC_CUSTOM_HEADERS` environment variable, which takes one `Name: Value` pair per line. For a routing header called `X-Org-Route`, Tomasz runs this in Bash or Zsh:

```bash
export ANTHROPIC_CUSTOM_HEADERS="X-Org-Route: prod"
```

In PowerShell, the equivalent is:

```powershell
$env:ANTHROPIC_CUSTOM_HEADERS = "X-Org-Route: prod"
```

The header travels alongside his gateway credential and does not replace it.